A finance analyst at a subscription software company already has a custom skill that teaches Claude her company's warehouse, but it knows nothing about billing data, and revenue queries keep coming back wrong. She needs to extend it without starting over.

The data-context-extractor skill, part of the data plugin in Anthropic's anthropics/knowledge-work-plugins repository, handles this in Iteration Mode, its mode for improving an existing skill. After loading the skill and identifying the gap, Claude reaches Step 3, "Targeted Discovery." It tells Claude to do three things for the identified domain. First, use the `~~data warehouse` schema tools, meaning the tools of the connected warehouse, to find tables in that domain. Second, ask domain-specific questions. Third, create `references/[domain].md` using the domain template. For her finance gap, the new file would be `references/finance.md`.